**Q: We've got an old Vuetify 3 codebase and I'm dreading the jump to version 4. Does Vuetify MCP give Claude anything to help with that?**

Two tools in Vuetify MCP address upgrades:

```
get_upgrade_guide
get_v4_breaking_changes
```

Vuetify MCP is the official hosted Model Context Protocol (MCP) server for the Vuetify ecosystem, and v3→v4 upgrade guidance is among the material it makes available to Claude, Cursor, Grok and other MCP clients. Migrating a v3 project is also one of the examples the Claude marketplace listing gives for when to use the server, so that the agent works from current information instead of training-cutoff guesses.